An engineer who maintains the tooling for a team of risk analysts has been asked to review a pricing add-on for Claude before colleagues start using it. His two questions are practical: what exactly does it contain, and where do the calculations happen?

The marketplace page for the Pyvar Derivatives plugin answers both under "What's included". One component is shown there, a skill named `pyvar-derivatives`. Its description says that it runs pyvar's 62 derivatives-pricing functions on the live pyvar.com API. So the pricing functions belong to pyvar, and the skill runs them against pyvar's online service at pyvar.com. In his review he can record the plugin name (Pyvar Derivatives), the skill name (`pyvar-derivatives`), the number of functions (62) and the service they run on (the live pyvar.com API).